A 30-day storage period for local session data, limited to Cowork and Claude Code, is what the Compliance API provides to an organization that has HIPAA readiness enabled. Local sessions from other Claude products are not available to such an organization. A different condition causes a session to be left out of the Compliance API altogether, and that condition is zero data retention being in effect for the session.